Runway Ads is the same agent as Runway Agent, connected to a brand's Meta, Google, TikTok and LinkedIn accounts. It entered beta in September and became generally available in October. Runway built it after ads became one of Runway Agent's biggest uses faster than the company expected. Ads wear out quickly, and performance data lived in ad tools while the creative was made somewhere else, so useful insights rarely reached the people making the next ad.